A documentary studio limits how much its archival-research agent can spend per film. One job halted at the limit, and the developer's code, which files every stop as either finished or failed, has no place for it.

On Claude Managed Agents this stop is a `session.status_idle` event with `stop_reason.type` `budget_reached`. It differs from the terminal reasons `end_turn` and `retries_exhausted`: the session is paused at its spend cap and can still go on. No event resumes it, though. A `user.interrupt` sent during this pause is accepted and ignored.

The client has two paths. To continue the research, it changes the session's `budget`, typically by raising it, or removes it. The amount is in cents, so "500" is $5. If the studio will not spend more, the client breaks out of the stream loop and treats the session as done.